**Q: My cofounder says we should have Claude attack our idea before we interview any users. I figured that's backwards. Who's right?**

Your cofounder's order matches Anthropic's Founder's Playbook. Once the hypothesis is testable, the guide says to ask Claude to argue against the idea and find disconfirming evidence. That can bring up negative market signals, failed competitors, customer behavior patterns, and structural obstacles that a supportive synthesis would have deprioritized. The purpose is to reach customer discovery with assumptions already stress-tested against the strongest counterarguments, so that interviews are open-ended instead of a hunt for confirmation. The practice also continues afterward: the guide calls using Claude as a structured devil's advocate "a core use case at every stage of the AI startup life cycle."